Sam runs a Model Context Protocol (MCP) server that wraps a queued rendering service, and he wants clients to know that it can return a handle for slow jobs instead of blocking. MCP Tasks is the extension for that, and a server announces it in the capabilities it returns from `server/discover`:

```jsonc
{
  "jsonrpc": "2.0",
  "id": 1,
  "result": {
    // Other fields...
    "capabilities": {
      "extensions": {
        "io.modelcontextprotocol/tasks": {},
      },
    },
  },
}
```

The identifier `io.modelcontextprotocol/tasks` goes under `extensions` inside `capabilities`, with an empty object as its value. Advertising covers only the server's half of the agreement. Task support requires explicit opt-in from the client too, so Sam's server may return tasks only to clients that declare the same extension.